**Q: I'm new to Zoom's API. I can see the thing I want right there in the Zoom interface, but the API says it isn't found. How can that be?**

Check the identifier you're sending. The REST API preflight runbook in the partner-built Zoom plugin, part of Anthropic's knowledge-work-plugins repository, says that when a resource exists in the UI but the API returns not found, a mismatch in ID type or encoding is a top cause.

ID type means the numeric Meeting ID, used for many standard meeting operations, versus the Meeting UUID, used for some past-instance, recording and report operations. Encoding matters when a UUID contains `/` or `+`; such values need careful URL encoding, doubled where needed.